Connections, APIs, exports, environments and file definitions in Celigo each have a listing tool available to Claude: `list_connections`, `list_apis`, `list_exports`, `list_environments` and `list_file_definitions`. So do AI agents, guardrails and audit log entries, through `list_ai_agents`, `list_guardrails` and `list_audit_log_entries`. These resource-listing tools come with the Celigo connector, found in the Claude marketplace on claude.com.